**Custom tool, long video transcode, served through `EnvironmentWorker`. How long do I get?**

325 seconds. The same limit applies to a custom tool that the session tool runner serves. Turning on async tools in Claude Managed Agents lets the agent keep working while calls run, but the calls keep their time limits. Moving the job into `bash` won't help, since that tool gets about 5 minutes.

For longer work, answer the custom tool from your own code without either helper, because such a call has no limit. Send the result when the transcode finishes, as in this Python snippet:

```python
client.beta.sessions.events.send(session.id, events=[{
    "type": "user.custom_tool_result",
    "custom_tool_use_id": call.id,
    "content": [{"type": "text", "text": text}],
    "is_error": False,
}])
```